Win rate, a funnel conversion measure in the growth-pulse skill of Anthropic's small-business plugin, has three default levels: green at 20% or higher, yellow at 10% to 20%, and red below 10%. The skill's thresholds file marks the green cutoff "confirm with owner" because win rate "varies enormously by industry". A threshold still carrying that mark should produce a one-line note at the top of the first pulse report.